An estimated token count complements thinking titles in a streamed Claude Messages API response. Titles are beta status lines, enabled with `thinking.display` set to `"titles"`, that say what Claude is working on, and they can stop before the reasoning ends. A gap after a title therefore isn't a stall, and Claude may still be thinking. Adding the estimated token count to the same stream lets the interface keep showing progress once titles have stopped.